Each new climbing gym in a fitness franchise gets its own Slack channel, and an onboarding script prepares Claude there. The developer treats any error from the script as proof that the channel was never set up, then finds supposedly failed channels in the change history.

Setting up a channel in Claude Tag records two Activity Feed events. `ccr_agent_created` marks the setup, and `ccr_agent_slack_binding_created` marks the channel being tied to its Slack IDs. A request that returns a channel setup error records both events too, because it set the channel up first.

His report should count the pair as one setup and accept that an errored request can stand behind it. The events appear only while the Compliance API is on. The Claude Tag API is in beta and open to Claude Enterprise organizations only.